**Which fixes come first for a podcast editing service?**

Two engineers maintain a podcast editing service whose agent, on Claude Managed Agents (beta, header `managed-agents-2026-04-01`), makes a dozen Claude API calls from a `limited` cloud sandbox. They need to rank the cleanup work.

Before December 14, 2026, only three groups of restrictions apply, and these calls already fail:

- Creating or updating an `mcp_oauth` vault credential with a `refresh` block (403).
- Validating an `mcp_oauth` vault credential (400 with the session's organization's key, 400 or 403 with another organization's).
- Creating, updating or deleting memory stores or memories, archiving a memory store, or redacting a memory version (403).

Those three go at the top of the list. The remaining errors, such as those for creating sessions or sending session events, reach sandboxes in stages from December 14, 2026. A passing test therefore settles nothing: move every restricted call out of the sandbox even if it still works.